# Troubleshooting: an MCP server is unavailable in a Claude Code CI run, with no warning

**Symptom.** A pipeline runs `claude -p` (non-interactive Claude Code) with `--mcp-config`. The job exits cleanly and the log shows no warning, but one of the configured MCP servers never took part.

**Why the log is quiet.** Claude Code checks each `--mcp-config` entry at startup and skips any that fail validation without stopping the run. The stderr warning about skipped entries appears only when you run the command yourself in a terminal. If stderr is redirected, or captured by a CI runner or an SDK host, nothing is printed, and the `mcp_server_errors` field is the only report.

**Check 1: rerun it by hand.** In a terminal with stderr left alone, look for a line such as `Warning: 1 MCP server skipped due to invalid config:`. The reason for each skipped entry follows it.

**Check 2: read the stream.** With `--output-format stream-json`, find the `system/init` event (the session metadata) and open `mcp_server_errors`. Each entry's `type` is a skip category, for example `unknown_type`, `url_missing_type`, `invalid_config` or `reserved_name`. A typical validation failure is a `url` entry with no `type`. Handle a category you don't recognize as a generic skip.

**Check 3: consider timing.** If the entry passed validation, look at its `status` in `mcp_servers`. From v2.1.221, Claude Code holds the first turn for servers that are still pending, up to the `MCP_TIMEOUT` startup timeout, which defaults to 30 seconds. Two exceptions apply: a remote server with a cached tool list skips the wait and shows `pending` in `system/init`, and a self-hosted environment uses a shorter wait.